**Ordinary request, no Safety Case. Does the customer learn anything from it?**

They hold the EFS bucket and send traffic through us.

No Transcript is produced for it. Under Enterprise Frontier Safeguards (EFS), a customer's own bucket receives Transcripts, the readable copies of prompts and responses, only for requests that lead to a Safety Case.

The missing Transcript doesn't guarantee that your text stays unknown. Because this customer holds the bucket and also sends requests, they might infer text that your platform adds to those requests, even with no Safety Case at all. Your system prompt, tool definitions, and tool results all count as such text. Write them without secrets, including for routine requests.